The `path` field of a memory in a Claude API memory store (beta) is the memory's hierarchical location within the store, for example `/projects/foo/notes.md`. Paths are case-sensitive, so `/projects/foo/Notes.md` and `/projects/foo/notes.md` are different paths. Each path is also unique within a store, which means one store holds no more than one memory at a given path.